**Design note: inputs and outputs of a workspace report tool**

An internal tool will print the workspaces where a federation rule is enabled, using the Claude API's beta List Federation Rule Workspaces endpoint, `GET /v1/organizations/federation_rules/{federation_rule_id}/workspaces`, with an `org:admin` OAuth access token. This note records which request options the tool exposes.

**Required argument.** The tool takes one value, the federation rule's ID. It fills `federation_rule_id`, the string that is the endpoint's sole path parameter.

**Options not exposed.** Two optional query parameters exist. `limit` is described as the number of results per page, with a default of 20, a minimum of 1 and a maximum of 100. `page` is an opaque cursor copied from a previous response's `next_page`. Since neither has any effect on this endpoint, flags for them would mislead users, and the tool omits both.

**Headers.** `anthropic-version` (a string) and `anthropic-beta` (an array of AnthropicBeta values) are both optional, so the tool lets users set either one and requires neither.

**Output columns.** The columns follow the fields that each `data` item has in the endpoint's example response: `workspace_id`, `workspace_name`, `federation_rule_id`, `created_at` and `created_by_actor_id`. The remaining field, `type`, has the value `"federation_rule_workspace"` in that example and gets no column.

**Footer text.** The report ends with a reminder that it shows explicit per-workspace enablements only, and that `applies_to_all_workspaces` and a legacy single `workspace_id` have to be checked on the rule.